The "Quick Verification" step in Kashyap Coimbatore Murali's Claude Code ROI guide confirms that telemetry works before any Prometheus setup begins. It enables telemetry, selects the console exporter, sets the export interval to `1000`, and runs one short prompt:

```bash
export CLAUDE_CODE_ENABLE_TELEMETRY=1
export OTEL_METRICS_EXPORTER=console
export OTEL_METRIC_EXPORT_INTERVAL=1000
claude -p "hello world"
```

The check succeeds when metrics print to the console, such as resource attributes followed by the `claude_code.cost.usage` metric.